A vendor manager at a financial firm spends most of her week writing requirements documents and has little time left for the suppliers themselves. She wonders whether someone in a similar job found that AI changed this balance.

At Norwegian Bank Investment Management (NBIM), manager of Norway's sovereign wealth fund, the Head of Service Provider Management described such a shift after Claude was deployed: "I can now move on from tedious requirements writing to improving our processes, following up more on vendors, or doing greater budgeting." Anthropic's financial services guide to building autonomous AI agents quotes the remark as part of a wider report from NBIM employees, who said they could focus on more strategic, enjoyable work instead of tedious tasks. For the vendor manager, the quotation names where the freed time went: processes, vendor follow-up and budgeting.